**Q: Our project calls an older Claude Opus model through Microsoft Foundry and I'd rather not hand-edit everything to upgrade. Is there tooling for that?**

Claude Code can migrate your code to a newer model. Give it this command:

```text
/claude-api migrate this project to the latest Claude Opus model
```

Two Foundry details matter when you review the result. The `model` parameter takes a deployment name, which equals the model ID only by default, and you need a deployment of the newer model in your Foundry resource before you can call it. Hosting also varies by model: Claude Opus 5.6 (`claude-opus-5-6`) is hosted on Anthropic only, whereas Claude Opus 5.5 (`claude-opus-5-5`) can be hosted on Azure or on Anthropic.